Nikhil Park's shell has the upstream API key exported, and his tool server works when he starts it by hand. When his test script launches the same server as a subprocess, every call fails as though no key were set.

The cause is how the MCP TypeScript SDK v2 starts child processes. `StdioClientTransport`, the client transport that runs a server over stdio, hands the child only a safe default environment: `PATH`, `HOME` and similar variables. Nikhil's key isn't among them, so it has to be passed explicitly through `env`, as do any other settings the server reads.

The pattern spreads the defaults from `getDefaultEnvironment()` and then adds the server's own variables:

```typescript
new StdioClientTransport({
  command: "node",
  args: ["dist/index.js"],
  env: { ...getDefaultEnvironment(), EXAMPLE_API_KEY: process.env.EXAMPLE_API_KEY ?? "" }
})
```

He replaces `EXAMPLE_API_KEY` with the variable name his server uses.